**Phrases that start client meeting preparation**

A request containing "quarterly review", "client meeting", "client review", "prep for [client name]" or "meeting prep for [client]" matches the triggers of one skill in Anthropic's anthropics/financial-services GitHub repository. The occasions it serves are the run-up to a quarterly review, an annual checkup or an ad-hoc meeting with a client. These triggers and occasions belong to `client-review`, a skill in the meeting-prep-agent plugin.